**Q: A script is doing damage and has to stop. Message or interrupt?**

Interrupt. In a Claude Managed Agents session with async tools (beta, header `managed-agents-2026-04-01`), a `user.interrupt` event ends every open script on each thread that it reaches and closes those threads' open calls. That makes it the right event when stopping is mandatory.

A `user.message` asking the agent to end one script is the narrower option. It targets only part of the primary thread's work, so other scripts can carry on, but it is a request and the agent might not act on it. Keep the message for cases where you would like one script ended, and send `user.interrupt` when the script must end.